**Side project, Start tier. How much work can I have pending in Claude's Message Batches API before I hit a ceiling?**

Up to 200,000 batch requests can sit in the processing queue at one time on the Start tier. A batch request is one part of a Message Batch, and a single batch can hold at most 100,000 of them, so two full-size batches fill the queue. The tier also allows 1,000 requests per minute (RPM). These figures are shared across all models. They are the standard Start tier limits: new organizations and those with limited usage history may begin in the Evaluation tier, which has lower limits. Check `platform.claude.com/spending/rate-limits` in the Claude Console for your tier and current limits.